"Final" has two senses in the Model Context Protocol (MCP) process, as SEP-2596 (created 2026-04-17) points out. A specification revision is Final when a later revision supersedes it, per the versioning guide. A SEP reaches Final when its status advances under the SEP guidelines. Context usually shows which sense applies, and where it does not, SEP-2596 writes "the SEP reaches Final" or "Final revision" explicitly.